**Writing a "hello world" tutorial for Claude Managed Agents. What has to be the very first API call?**

`POST /v1/agents`, with no exceptions. An agent is the persisted config, and `model`, `system`, `tools`, `mcp_servers` and `skills` are top-level fields of that request. A session requires the ID of an agent that already exists, so your tutorial has nothing to start until the agent is created.

The second call is `POST /v1/sessions`, which references the agent:

```json
{ "agent": "agent_abc123" }
```

That string shorthand uses the agent's latest version. Tell readers that the two calls run at different frequencies: the agent is created once and its ID is stored, while a session is created on every run.